**Q: We run an agent on the Claude API that works through a queue of insurance claims in one conversation. If compaction fires halfway through, does it forget the claims it already decided?**

It keeps a compressed account of them. Server-side compaction (the `compact_20260112` edit, enabled with the `compact-2026-01-12` beta) has the same kind of timing as tool use clearing: it fires once accumulated results push the history over its trigger, which defaults to 150K input tokens. What happens next differs. Tool use clearing removes older tool results and leaves short placeholders, whereas compaction summarizes the older turns.

After it fires, the model works from that summary of completed work in place of the verbatim turns. To steer what the summary retains, supply an `instructions` string, keeping in mind that it replaces the default summarization prompt.